**What actually goes into each row when the claim-chart skill maps evidence in civil mode?**

For each element of the claim or defense, the claim-chart skill in Anthropic's claude-for-legal repository records the supporting evidence with a pin cite, a reference to the exact spot. The forms it shows include:

- Deposition: `[Doe Dep. 42:15–43:7]`
- Declaration: `[Smith Decl. ¶ 12]`
- Produced document: `[DEF00012345 at 3]`
- Admission: `[Def.'s Resp. to RFA No. 5]`
- Exhibit: `[Trial Ex. 14 at 2]`
- Expert report: `[Jones Expert Rep. at 18]`
- Discovery response: `[Pl.'s Resp. to Interrog. No. 8]`

Purely legal elements cite a statute or case. Testimonial or documentary evidence is quoted verbatim, with no paraphrase. The row also cites contradicting evidence, which the skill calls the row's vulnerability.